Three skills and a single connector come with Markifact's Google Ads plugin for Claude. Onboarding is handled by `getting-started`, general Google Ads work by `google-ads`, and full account audits by `google-ads-audit`. The address that the Markifact connector reaches is `api.markifact.com`. In the Claude marketplace, these four items are what is included in Google Ads by Markifact.